**Querying TCGA pathology slides from Claude**

A researcher in drug discovery, drug development or clinical research may want to ask questions about H&E pathology slides in the TCGA database and get granular answers. The AI agent that turns those slides into queryable insights is Owkin's Pathology Explorer. Claude reaches it through the Owkin connector, an integration for Research Use Only that is built on Claude's support for remote connectors.